**TypeScript: which package and option name for a regional Bedrock call?**

*I copied `aws_region` from a colleague's Python code into my TypeScript project for Claude on Amazon Bedrock. Is that the right spelling here? I want the US endpoint.*

TypeScript spells the option `awsRegion`. The client is the default export of `@anthropic-ai/bedrock-sdk`, and the `us.` model prefix chooses the US regional endpoint (CRIS) on `bedrock-runtime`:

```typescript
import AnthropicBedrock from "@anthropic-ai/bedrock-sdk";

const client = new AnthropicBedrock({
  awsRegion: "us-west-2"
});

const message = await client.messages.create({
  model: "us.anthropic.claude-opus-4-6-v1",
  max_tokens: 256,
  messages: [{ role: "user", content: "Hello, world" }]
});
```

For this Claude Opus 4.6 example, run `npm install @anthropic-ai/bedrock-sdk@0`. That installs the last major version before API version `2026-10-21`, which models numbered 4.6 or lower don't support on Bedrock.